Unpriced models, meaning models without a list price, are incompatible with session budgets in Claude Managed Agents. Creating a budgeted session returns a 400 when its agent uses such a model, and the same holds for any agent on its multiagent roster, including the advisor's model. If a budgeted session is already running and its usage comes to include an unpriced model, a change to the budget is rejected, and the budget has to be removed for the session to resume.